The Windsor.ai Ads and Marketing Data plugin opens its Claude marketplace listing with nine sources whose data it analyzes: Instagram, Meta Ads (Facebook Ads), Google Ads, Google Analytics 4, YouTube, Search Console, TikTok, Google Business Profile and Facebook Pages. Users can work with data from these nine in Claude, Cowork and Claude Code, with the connection running through Windsor.ai.